**Q: I saved the draft from `/auto-mode-setup` and now Claude Code wants to delete my `Bash(*)` allow rule. Why? I thought that rule was what kept things running smoothly in auto mode.**

That rule has no effect in auto mode, where a classifier reviews tool calls and Claude Code ignores broad allow rules such as `Bash(*)`. After saving an `/auto-mode-setup` draft, Claude Code offers to remove two kinds of `permissions.allow` rules from `~/.claude/settings.json`:

* Rules that auto mode ignores, such as `Bash(*)`
* Rules that auto-approve destructive commands

Your rule falls in the first group. This step is an offer that comes after the draft has been saved, so the removal is your decision. When you're done, `claude auto-mode config` shows the resulting auto mode configuration.